An auditor inherited an Excel workbook and wants a rough sense of its size before asking Claude to work in it.

Claude for M365 gauges Excel risk by total used cells across all sheets, and he can estimate that figure by hand. On each sheet, he presses Ctrl+End to move to the last cell. He multiplies the number of the last row by the number of the last column, then adds the results for all sheets. A last cell of Z100000 is column 26 and row 100,000, about 2.6 million cells.

Formatting on empty cells moves the last cell, so a sheet can count as larger than its data. As a guide, totals under 1 million work well, 1 to 5 million carry higher risk, and over 5 million is use at your own risk.